The module path `github.com/anthropics/anthropic-sdk-go/v2` identifies the Anthropic Go SDK, and the Claude API quickstart uses it in two places. The first is the `go get` command that adds the SDK to a new module, and the second is the `import` block of `main.go`. The quickstart creates the directory and initializes the module before fetching the SDK.

```bash
mkdir claude-quickstart && cd claude-quickstart
go mod init claude-quickstart
go get github.com/anthropics/anthropic-sdk-go/v2
```

```go
import (
	"context"
	"fmt"
	"log"

	"github.com/anthropics/anthropic-sdk-go/v2"
)
```